Elena is writing scripts for an activity prediction model in her terminal with Claude Code. She wants compound and potency data available in that same session, without switching to a browser.

The ChEMBL connector, which gives Claude access to EMBL-EBI's ChEMBL database, also works in Claude Code. The setup starts in Claude:

1. Connect ChEMBL in Claude. An individual user does this at Settings > Connectors by finding "ChEMBL" and clicking "Connect".
2. Sign in to Claude Code with the same Claude account, running `/login` to switch accounts if needed, then restart Claude Code.
3. Run `/mcp` and check that the connector appears in the claude.ai section of the list.

If Elena does not see it there, she selects "Show unused connectors" at the end of that section.